A company whose CEO champions AI across drug development for multiple years, and which has secured multi-year investment with AI embedded in portfolio planning, sits at the top of two readiness scales. One step down, the C-suite shows interest amid competing R&D priorities, and there is an annual AI budget and a dedicated informatics team. At the bottom, AI counts as an IT or informatics project and funding is tied to individual studies. These scales are the executive commitment and the budget and resources dimensions of Anthropic's Life Sciences AI Adoption Index.